JSON that ends mid-value, or comes back with little or nothing in it, points to the output limit when the request used Claude structured outputs. The response need not have used the whole allowance, since this kind of cutoff can happen before the limit is reached, and what it returns might fail the schema. `stop_reason: "max_tokens"` confirms the cause. Send the request again with a larger value. Which name to change depends on the SDK language: C# and Go use `MaxTokens`, Java and PHP use `maxTokens`, and Python uses `max_tokens`.